An Owner, meaning someone with the Owner or Primary Owner role in Claude Enterprise, is the person who opens an MCP tunnel's page in claude.ai. The page is reached from **Organization settings > Tunnels**, at https://claude.ai/admin-settings/tunnels. When an install has stored a wrong tunnel domain or ID, the Owner opens the correct tunnel's page and reads the right values there, and those values replace the wrong ones in the install's configuration.